A logistics coordinator at a freight company deals with a long list of carriers, depot codes and contacts, most of which come up only occasionally. He worries there is no room to record them all for Claude.

The memory-management skill in Anthropic's productivity plugin has a file for exactly this: `memory/glossary.md`. The skill describes it as the complete decoder ring, covering everyone and every term, and says it can grow indefinitely. It is searched when something isn't in `CLAUDE.md`, the short working-memory file that holds only the most common people and terms.

He can keep adding rarely used depot codes and occasional contacts to `memory/glossary.md`. His frequent contacts and everyday abbreviations stay in `CLAUDE.md`, and the glossary supplies the rest when a term is missing there.